A portfolio manager has a hunch that trucking stocks look expensive, but he wants to know what they are expensive relative to. The valuation context step of the `sector-overview` skill, found in Anthropic's anthropics/financial-services repository, supplies several reference points. It covers sector trading multiples, which are ratios of a company's market value to measures such as earnings, both at current levels and across their historical range. It examines what drives a premium or discount, naming growth, margins and market position. It gathers recent M&A transaction multiples, showing what buyers have paid for whole companies. It also asks how the sector compares to the broader market. He can then test his hunch against the sector's own history, against recent deals and against stocks in general.